Lena reviews code for a small agency that maintains a client's Flutter app built on the Zoom Video SDK. The last SDK upgrade meant edits in dozens of widgets, and she wants rules for the team that make the next one less painful.

The design guidance in the video-sdk skill of the partner-built Zoom plugin, in Anthropic's knowledge-work-plugins repository, offers three. Event-to-state mapping should be kept centralized, so Lena would ask for one place that turns event callbacks into app state. SDK enums and errors should be treated "as versioned contracts", which ties them to the SDK version in use. Calls to helpers, the wrapper's objects for areas such as audio, video and chat, should be isolated behind adapter methods, and the guidance gives the reason: "for easier upgrades." Under the third rule, her widgets would call the team's own adapter methods, and only those adapters would call the helpers.